**I'm following the tool use lesson in the Claude with Amazon Bedrock course and want to rebuild the starting setup myself. What's in place before the first tool gets written?**

The Python setup has two parts. First, it creates a `boto3` client for `bedrock-runtime`. Second, it defines three helper functions: `add_user_message`, `add_assistant_message` and `chat`.

With the client and helpers ready, the course moves on to tool functions, which are plain Python functions that get executed when Claude decides it needs additional information to help the user. The first is the simplest, a function that returns the current date and time. After that comes a JSON Schema describing the function to Claude.